**How a policy-diff run ends: the handoff and the decision tree**

The regulatory-legal plugin in Anthropic's claude-for-legal GitHub repository includes a skill called policy-diff, invoked as `/regulatory-legal:policy-diff`. It compares a regulatory change against an indexed library of the user's policies and rates each requirement's gap as None, Partial or Full. Partial means that the policy addresses some of the requirement but not all of it. Full means that the policy contradicts the requirement or doesn't address it.

Two things happen once the comparison is done.

The first is a handoff to another skill, gap-surfacer. Each gap rated Partial or Full becomes a tracked item there, and each tracked item carries an owner and a deadline.

The second is the closing part of the output that the lawyer reads. The skill instructs Claude to finish with a next-steps decision tree, a set of options for what to do with the findings. The tree is defined under `## Outputs` in the plugin's CLAUDE.md configuration file. It has five default branches:

1. Draft the X
2. Escalate
3. Get more facts
4. Watch and wait
5. Something else

These defaults are, in the skill's words, "a starting point, not a lock-in." Claude is told to customize the options so that they fit the diff it has just produced. Choosing among them belongs to the attorney. The skill states the division in one sentence: "The tree is the output; the lawyer picks."